**Tool definitions to update when moving to Claude Opus 5.6**

A Messages API request lists its tools in the `tools` array, and Anthropic-defined tools carry a version in their `type` value. Claude Opus 5.6 rejects some versions that earlier models accepted, so changing only the model ID can produce a 400 error. Which definitions need work depends on the model that the application is leaving.

Computer use is the concern for teams that run Claude Opus 5.5 or Claude Sonnet 5.5 on Amazon Bedrock. Both models accept the `computer_20251124` tool on that platform, but Claude Opus 5.6 answers it with a 400 error. The migration has three parts: declare `computer_toolset_20260801`, drop the beta header that the earlier version used, and update the agent loop, which is the code that runs Claude's actions and returns the results.

Applications that come from Claude Opus 4.1 need to look at the text editor tool. The only version that Claude Opus 5.6 accepts is `text_editor_20250728`, and it is declared under a different name than the older tool. In Python, the change looks like this:

```python
# Before
tools = [{"type": "text_editor_20250124", "name": "str_replace_editor"}]

# After
tools = [{"type": "text_editor_20250728", "name": "str_replace_based_edit_tool"}]
```

Any code that uses the `undo_edit` command has to be removed along with the old entry.

Code execution is a softer case for the same Claude Opus 4.1 applications. If one of them uses `code_execution_20250522`, upgrading to `code_execution_20260521` is worth considering during the migration. That upgrade is a suggestion, whereas the text editor change is required.